**I use the Claude Code extension in VS Code. It runs on my laptop and still works since our HIPAA configuration went in, so it's covered as local mode, isn't it?**

No. The Claude Code extensions for VS Code and for JetBrains aren't part of Claude Code (local mode), and your organization's Business Associate Agreement (BAA) with Anthropic doesn't cover them. They keep working with the HIPAA configuration applied, so the fact that the extension runs tells you nothing about coverage.

Under the HIPAA configuration, "(local mode)" means local sessions in three places only: Claude Code in the terminal, Claude Code in the Code tab of Claude Desktop, and Cowork in Claude Desktop. Anthropic's HIPAA-ready offering Implementation Guide has the full list of Eligible Services.